**What `javascript_exec` can reach in a logged-in profile**

`javascript_exec`, one of the calls in the beta browser toolset of the Claude Python and TypeScript SDKs, runs script in the page and is off by default. The script acts with whatever authority the page has, which includes the page's cookies, its storage, and any sessions that are signed in. For that reason, the browser profile must not be logged in to an account unless you would be willing to give Claude that account's data and let Claude take that account's actions.